**Q: My plan for URL elicitation: the MCP client asks the user to type their username and sends it to my server, and I match it to whoever finishes the browser flow. Good enough?**

That design fails the identity requirement in Model Context Protocol proposal SEP-1036 (created 2025-07-22, status Final). The goal is right: a server must verify that the user completing a URL elicitation (the out-of-band browser interaction) is the same user who initiated the request. The method is the problem, because the check must not rely on untrusted input from the client, and user input is the proposal's own example of untrusted input. SEP-1036 also requires servers to bind elicitation state to authenticated user sessions. The proposal is a historical record, and the current MCP specification takes precedence.